**Tightening a prototype's shortcut**

While prototyping a restaurant menu translator on EC2, a developer hadn't yet chosen an IAM role name and wrote a catch-all pattern. The AWS account also contains roles for build jobs and other teams.

The pattern lives in a federation rule, the part of Workload Identity Federation (WIF) that decides which AWS-signed tokens can be exchanged for Claude API access:

```json
"subject_prefix": "arn:aws:iam::123456789012:role/*"
```

As written, it matches every IAM role in the account. Any principal able to assume any matching role can obtain a federated Anthropic token, build jobs included.

Replace it with the full role ARN in the form `arn:aws:iam::<account>:role/<role-name>`, leaving off the trailing `*`:

```json
"subject_prefix": "arn:aws:iam::123456789012:role/menu-translator"
```

With the ARN pinned, the account's other roles no longer match the rule.